**On Google Cloud I split my tenants' Claude Skills into several workspaces inside one project. That isolates them, doesn't it?**

Not on Claude Models on Google Cloud (Anthropic managed). There, Google Cloud's IAM governs workspace access, and an IAM role extends to all of the workspaces in the Google Cloud project. Splitting resources across workspaces within a single project therefore places no limit on who can read, use or manage them, and that includes custom Agent Skills (your uploaded instruction and script bundles). Claude Platform on AWS behaves differently: an IAM policy there can name one workspace to grant or deny access. Don't carry that expectation over to a Google Cloud project.